Before marking a project file as deleted, refresh its ID. Anthropic's Compliance API assigns a fresh `claude_proj_file_...` ID every time the file is saved, so an ID captured earlier than the most recent save usually stops resolving even though the file remains. Listing attachments with `GET /v1/compliance/apps/projects/{project_id}/attachments` reveals the ID now in use. The symptom of an outdated ID is a 404 `not_found_error` reading `No file is found with the provided id.`